A developer at a bike-rental company is preparing a bulk job in which Claude summarizes customer reviews. She plans to tag each request with the shop's city, so forty reviews would all carry the label "lisbon".

That scheme breaks a rule of the Claude API's Message Batches. The label in question is `custom_id`, a string ID that the developer creates for each request, and no two requests within the same Message Batch may share one. Uniqueness matters because results may come back out of request order, and `custom_id` is the field that connects each result line to the request that produced it.

She can keep the city and add the review number, giving values such as `lisbon-0001` and `lisbon-0002`. When she later reads the batch results, every line points to a single review.